A freelance developer publishes a starter kit for apps that generate long form letters. In the kit, Claude hands each letter to a tool, and early testers complain that nothing shows on screen until the letter is finished. The kit's README has a table of platform properties that should stay accurate after the fix.

The fix is fine-grained tool streaming, which delivers tool input in fragments without the API buffering or validating it first. One field on the user-defined tool turns it on, in a streaming request:

```json
{
  "name": "save_letter",
  "description": "Save a drafted letter",
  "eager_input_streaming": true,
  "input_schema": {
    "type": "object",
    "properties": {"body": {"type": "string"}},
    "required": ["body"]
  }
}
```

In the README, the HIPAA row reads Eligible. An application that needs HIPAA readiness can use the feature on the `/v1/messages` endpoint. The kit should also catch JSON parse errors, because the assembled input can be invalid or cut off by a `max_tokens` stop.